**Q: How does the termination-review skill in Anthropic's employment-legal plugin connect an employee's recent history to particular kinds of claims?**

Four of its default high-risk flags do this. A recent complaint, whether to HR, an ethics hotline or a regulator, signals a retaliation claim. Being on protected leave or recently back from it signals leave-law interference or retaliation; the skill lists FMLA (Family and Medical Leave Act) or state equivalents, disability, parental and military leave.

The third flag pairs protected class with timing. It points to a discrimination claim when the protected class was recently disclosed or became visible, as with a pregnancy announcement, a religious accommodation request or a disability disclosure. Finally, an employee who raised concerns about illegality, safety or fraud implicates federal and state whistleblower statutes.